**`--api-key-stdin` and `--auth-token-stdin`**

These two global flags of the `ant` CLI, the Claude API's command-line tool, take a credential from standard input. `--api-key-stdin` reads the API key, and `--auth-token-stdin` reads the bearer token. Both flags read all of standard input, leaving none for a request body. A command that uses either one therefore has to supply its request body through flags such as `--model` and `--max-tokens`.